Why would a meal-kit company's help bot log a declined request under the name of its backup model? The team sends Claude API requests to one model and has fallback set up, so a refused request is retried on another. They suspect the retry never happened.

The log points the other way. The most common reason a refusal still comes back with fallback in place is that every model declined. The response is then the last model's refusal, and the `model` field names that last model.

The developer should read `model` on the refused response first. If every model declined, the team can retry on another model in their own code, provided the refusal's category allows it. Less common causes include an excluded category, no recommended model under default routing, a fallback model that couldn't run, and a request that skipped fallback.